**Q: I'm new to Claude Code tracing and want to group tool spans by name, but without the names people gave their MCP tools. Is there an attribute for that?**

Group on `tool_name_safe`. It is an attribute of the `claude_code.tool` span in Claude Code's OpenTelemetry traces (beta), available in Claude Code v2.1.268 or later. It is a version of `tool_name` that contains no user-chosen names.

Built-in tools such as Read or Bash keep their names verbatim. MCP (Model Context Protocol) tools are reported as `mcp_other`. One exception applies: MCP tool names that match a few fixed shapes come through unchanged, for example `playwright` tools named `browser_*`. So expect most MCP calls to land in a single `mcp_other` group, with those fixed-shape names showing up separately.